**Questions and answers: the MCP connector and setup in "Claude in Microsoft Foundry: Tool Integrations in Practice"**

*Which environment does the webinar address?*
It deals with Claude in Microsoft Foundry hosted on Azure. The session is available on demand, and it shows how the tool integrations offered there carry an agent beyond what one well-crafted prompt can achieve.

*What part does the MCP connector play?*
In the agent that the webinar builds, the MCP connector is the route by which the agent calls an external tool. That call is the fourth of five actions described. Before it, the agent picks the right tool with tool search, searches the web and pulls in a document. After it, the agent returns a result shaped with structured outputs.

*What determines which data leaves Azure through the connector?*
The webinar's answer is the connector's scoping. One of its stated topics is "How the MCP connector's scoping controls what data leaves your Azure environment."

*Does the session help with a first configuration?*
Yes. It presents the setup checks that get all five tools (tool search, the MCP connector, web search, web fetch, and structured outputs) running correctly the first time. The workflows are built from scratch, and the session covers the setup choices that matter most.

*Who presents it?*
Amanda Wong, from Applied AI at Anthropic, and Haoran Cheng, a Product Manager at Microsoft, are the featured speakers.